Operators of a self-hosted sandbox gained a way to list its pending work on Claude Platform on AWS on June 10, 2026, the day `GET /v1/environments/{id}/work` became available on that platform. Access to the endpoint was governed by an IAM action. Although the call returns a list of work, the action is named after the environment: `GetEnvironment`.